`web_fetch_20260209`, `web_search_20260209` and the versions after them have dynamic filtering built in. This Claude API feature, available on Claude 4.6 and later models (Fable and Mythos included), has Claude write and execute code that filters search results before they reach the context window. It activates automatically. Even though code runs, the request does not have to declare the `code_execution` tool separately or pass a beta header. This `tools` list, using a later version, is sufficient:

```json
{
  "tools": [
    { "type": "web_search_20260318", "name": "web_search" }
  ]
}
```